**My Claude API loop quits at `end_turn` like it always has, but since I switched to async tools the slow job's output never reaches the model. What changed?**

The exit condition changed. An async tool call is a slow call that you answer right away with `status: "running"` and complete later. With such calls in play, `end_turn` no longer means you are done. While any call is still running, the loop has to stay alive so that it can send that call's result. Track the outstanding calls and leave only when none remain.

This logic has to live in a loop you write yourself. The SDK tool runner (beta) doesn't support async tools, so switching to it is not a fix.